If the server in a self-hosted Claude Managed Agents Docker Compose stack never comes up, the step that creates the database tables deserves the first check. That step runs once in its own container, and an exit status of `0` from it is a precondition for starting the server. The container is named `migrate`, and this command prints its log:

```bash
docker compose logs migrate
```